**Reconnected a connector, but the old Slack DM still lacks it**

You fixed a connector on claude.ai, went back to your DM thread with Claude in Slack, and nothing changed. Replying inside that thread won't help, since older DM threads stay on the connectors they had at the outset. Write a fresh top-level direct message to Claude instead. The reason is that Claude Tag reads in connectors when a session begins, so a connect or reconnect only reaches sessions started afterward.